Sizing hardware for a 3D-print slicing service, a developer puts the big CPUs on the box that will run the agent backend, reasoning that the heavy slicing commands execute there.

Self-hosted Claude Managed Agents divides the work differently. The server, `cma-server`, serves the API, runs the agent loop, and stores agents, sessions, and each session's history. It also calls the inference provider whenever the agent needs the model. It never runs an agent's shell or file tools.

Those belong to workers, which take work from the server and run the shell and file tools in your sandboxes. A worker is either an `ant beta:worker` command or an SDK worker. Since slicing happens through shell commands, the slicer program and the compute for it go on the sandbox side. Separately, dynamic workflow scripts, on by default, do run in the server's own process.